**What happens when a Claude Code session fills its context window**

A Claude Code session can accumulate enough conversation, file contents and command output to hit the limit of what Claude can store and reference. At that point Claude Code frees space on its own: it works out which parts can be dropped and which can be condensed into summaries, so the context window returns to a usable size. This automatic process is known as compacting the conversation.